A `span.outcome_evaluation_end` event in Claude Managed Agents (beta) reports the grader's verdict on one iteration of an outcome. Its `usage` object has four token counts: `input_tokens`, `output_tokens`, `cache_creation_input_tokens` and `cache_read_input_tokens`. In this JSON example, iteration 0 met the rubric:

```json
{
  "type": "span.outcome_evaluation_end",
  "id": "sevt_01jkl...",
  "outcome_evaluation_start_id": "sevt_01def...",
  "outcome_id": "outc_01a...",
  "result": "satisfied",
  "explanation": "All 12 criteria met: revenue projections use 5 years of historical data, ...",
  "iteration": 0,
  "usage": { "input_tokens": 2400, "output_tokens": 350, "cache_creation_input_tokens": 0, "cache_read_input_tokens": 1800 },
  "processed_at": "2026-03-25T14:03:00Z"
}
```